**One endpoint, two jobs: tell users when their agent session goes idle, and page on-call when a vault credential can't refresh. How do I tell those Managed Agents webhooks apart?**

Branch on `event.data.type`, where `event` is what `client.beta.webhooks.unwrap()` returns after verifying the delivery. In Python:

```python
data = event.data
match data.type:
    case "session.status_idled":
        session = client.beta.sessions.retrieve(data.session_id)
        notify_user(session)
    case "vault_credential.refresh_failed":
        alert_oncall(data.vault_credential_id)
```

`notify_user` and `alert_oncall` stand for your own functions. The idle branch fetches the session with `data.session_id` because payloads hold only the event type and resource IDs. The failure branch passes `data.vault_credential_id` to the alert. Subscribe the endpoint to both types, since it receives only those it is subscribed to.